A single chat message sent in Chat and Cowork unified, the claude.ai chat experience with Cowork's features, decides where all of a user's project activity for that day is counted. With such a message it appears in `chat_cowork_unified_metrics.chat`, and without one it appears in `chat_metrics`. This rule applies when Claude Enterprise Analytics API user activity is filtered by project. The filter also makes `distinct_skills_used_count` in `chat_metrics` come back as `null`. It takes only classic project IDs and answers a `chan_` ID with a 400 error.